**Re-enabling a connector that the organization removed**

Once an organization has enabled a connector and later removed it, bringing it back is up to an owner in claude.ai, and no one else can do it. When the owner enables it there, the Connector Request is approved by that action. The beta Connectors API on the Claude Platform reports this situation with HTTP status 400 and the following code:

```json
{"error_code": "connector_previously_removed"}
```